**I figured `allowed-tools` only mattered in skill files. Does it affect a plugin's classification if it appears in some other Markdown file?**

It does. The Claude Enterprise Plugins API gives each plugin version a `reach` value summarizing how far it extends, and one condition for `privileged` is containing a Markdown file whose frontmatter pre-approves tools with `allowed-tools`. That file can be a skill, a command, or any other Markdown file in the version.

There are two exceptions. An empty `allowed-tools` value does not count. Neither does a value that lists one or more of `AskUserQuestion`, `TodoWrite`, and `ToolSearch` and nothing else. Adding any other tool to that list makes the file count. A version that declares an MCP server or a CLI is `remote` regardless.